While testing an integration, a freelance Rust programmer receives a failed response carrying an error code that his installed SDK version has never seen. He considers opening a pull request that hand-writes an error for it.

The CLAUDE.md contributor guide in Anthropic's anthropic-sdk-rust repository rules that out. Generated code maps each response to an error by its HTTP status and, where the spec declares error codes, by its code. A code that this SDK version doesn't know gets the error for its status, so his case is already handled. Contributors are told to leave that mapping to the generated code. Because the error for a status or a code is generated from the spec, nobody writes one by hand, and adding a new one is a spec change.